Before lunch, a backend developer hands his coding assistant five chores and leaves it in the mode where actions are checked automatically. He worries that one blocked command will leave the other four untouched until he returns.

Claude Code 2.1.268 improved auto mode denials with this situation in view. When auto mode blocks an action, the message Claude receives names the rule that blocked it. The message also asks Claude to try a safer method and to finish unrelated work before stopping to ask the user.

The change is in the text of the denial, and the blocked action is still denied. What differs is the instruction attached: look for a safer route, carry on with tasks that do not depend on the blocked step, and only then stop and ask him.